**My project folder is literally called `[WIP] project`. Square brackets are glob syntax, so I assume srt will treat the name purely as a pattern and miss the real folder. Is that what happens?**

That isn't what happens. Anthropic Sandbox Runtime (srt) reads a filesystem entry containing `*`, `?`, `[` or `]` as a pattern, and also as the path it spells when the part holding those characters exists on disk.

Suppose `/work/[WIP] project` is there. Then `/work/[WIP] project/keep` counts as both the pattern and the plain path. Likewise, `/work/[WIP] project/**/.env` is the whole pattern and, in addition, the pattern `**/.env` beneath that real folder. When an entry has several readings, a deny covers every one of them and an allow allows every one of them.